**Q: I was going to hook our whole test suite to every file edit in Claude Code for maximum safety. Any downside?**

It puts a heavy check in the wrong place. A Claude Code hook runs on each action that matches it, and most of Claude's actions are file edits and shell commands during implementation, so the build phase is where hooks can end up firing most often. A full suite attached to edits would run again on every matching edit. Build-phase hooks should instead be fast and scoped to the file that changed, such as running the formatter and linter after an edit. Move heavier checks, the full test suite included, to the commit or the pull request.